**Record the reply first, then decide what to do**

Whatever a subagent's reply turns out to be, Anthropic's orchestration mode example for the Claude API (Python) stores it in the conversation under the assistant role before making any choice. A paused turn is then re-requested, and a tool request is executed. Every other reply ends the loop with its concatenated text, followed by "(warning: subagent response was truncated at max_tokens)" when the output limit cut it off. The field steering these cases is `stop_reason`, with values `pause_turn`, `tool_use` and `max_tokens`.

```python
messages.append({"role": "assistant", "content": response.content})
if response.stop_reason == "pause_turn":
    continue
```